**Claude Code v2.1.217 and UNC or `/net` paths**

Claude Code v2.1.217 marks a change in the worktree-isolation guard, the check that keeps writes and commands from landing in the shared (main) checkout. In earlier versions the guard compared only the text of paths. As a result, a file inside the checkout that Claude addressed through a UNC share such as `\\server\share\file`, or through a `/net` automount path, wasn't blocked. From v2.1.217, a network-shaped path like that is refused when the session's checkout is on a local disk.